A ticketing platform's deployment pipeline registers and edits callback endpoints, while an on-call runbook replaces their signing secrets. The developer currently runs both with one broad role and wants to split it.

Webhooks on Claude Platform on AWS have six IAM actions under the `aws-external-anthropic` prefix, one per route:

| Action | Route |
| --- | --- |
| `CreateWebhook` | `POST /v1/webhooks` |
| `GetWebhook` | `GET /v1/webhooks/{id}` |
| `ListWebhooks` | `GET /v1/webhooks` |
| `UpdateWebhook` | `POST /v1/webhooks/{id}` |
| `DeleteWebhook` | `DELETE /v1/webhooks/{id}` |
| `RotateWebhookSecret` | `POST /v1/webhooks/{id}/regenerate_signing_secret` |

The pipeline's role takes the first five. The on-call role takes `RotateWebhookSecret`, with `ListWebhooks` and `GetWebhook` for finding and checking the right webhook.